The `messageBatches` IAM permissions govern message batch routes on Claude Models on Google Cloud (Anthropic managed). `messageBatches.create` authorizes `POST /v1/messages/batches`, `messageBatches.delete` authorizes `DELETE /v1/messages/batches/{message_batch_id}`, and `messageBatches.cancel` authorizes `POST /v1/messages/batches/{message_batch_id}/cancel`. Of the predefined roles, only Admin (`roles/claude.admin`) and User (`roles/claude.user`) have those three. `messageBatches.list`, which covers `GET /v1/messages/batches`, belongs to Viewer (`roles/claude.viewer`) as well.